**`BetaRepositoryRenamedErrorDetails` (Claude Tag API, beta)**

`BetaRepositoryRenamedErrorDetails` is the details object for the error code `repository_renamed` in Anthropic's beta Claude Tag organization API. That HTTP 400 error means an added entry is a former name of a repository that is available to the organization. The object carries `current_names`, a map in which each such entry, as sent, points to the repository's current entry.

```
BetaRepositoryRenamedErrorDetails
  current_names: map[string]
  error_code: "repository_renamed"
```